On Tuesday, Omar moved a budget analyst to a different seat tier on the **Users** page of Claude for Government. Later that week the analyst was back on the old tier, and nobody on Omar's team had touched it.

His agency has directory sync (SCIM provisioning) connected, which brings in users and groups from the identity provider. While sync is connected, the directory is the source of truth, so a role or seat tier set by hand can be overwritten.

A lasting change goes in one of two places. To move one person, Omar changes the group in the identity provider. To change what a whole group receives, he edits **Group mappings**, under **People** in the organization's admin view, where directory groups are mapped to seat tiers and roles.